One catch-all handler wraps every Claude call in Grace Mbeki's Python app for grading practice chess puzzles. It turns any failure into a string and searches it for words like "invalid," which makes the handling fragile and the logs hard to trace.

The Claude API gives her more structure than that. It returns HTTP status codes, a structured error response shape and request IDs, and the SDK provides typed exceptions, so Python code can handle errors by their kind instead of matching text.

Take a bad name in the `anthropic-beta` header, which enables experimental features. The status is `400`, and the JSON body has a top-level `type` of `"error"`, an `error` object holding `type` (`"invalid_request_error"`) and `message`, and a `request_id` such as `req_011CcnGfC9fELffo2EALu4Wd`.

Grace replaces the string search with handlers for the SDK's typed exceptions and records the status code, error type and request ID for each failure.